`analysis_markdown` is the analysis document for one trial that Claude writes under the `trial_checklist_condense` prompt of the Clinical Trial Forecast skill. Its length is capped at 2,500 words. It begins with a title line whose parts are separated by middle dots, starting with the trial's NCT registry id:

```
NCT · acronym · asset (mechanism) · sponsor · phase · status
```